A developer who maintains an open-source library has written a sorting routine that contributors keep misreading. He wants a short video that shows the flow as a chart, states the running time as a formula, and steps through the code, but he has no time to record and edit one.

The Explain by Scrimba plugin, listed in the Claude marketplace, includes a component named explain that creates a Scrimba video explainer. The listing describes this as an instantly generated video with narration, animations, mermaid diagrams, LaTeX maths and precisely composed code walkthroughs, rendered live on scrimba.com.

Each part of his wish list has a match: mermaid diagrams for the flow, LaTeX maths for the formula, and a code walkthrough for the routine. With the plugin added to Claude, he asks his agent to explain the routine, and the video renders on scrimba.com.